A Message Batches API call to Claude is not limited to one request per PDF. The same base64 `document` block, the content block that holds the encoded file, can appear in several requests of the batch. Only the `custom_id` label and the text prompt change between them. This Python example encodes the file a single time and builds two requests from it.

```python
import anthropic
import base64

with open("document.pdf", "rb") as f:
    pdf_data = base64.standard_b64encode(f.read()).decode("utf-8")

document_block = {
    "type": "document",
    "source": {"type": "base64", "media_type": "application/pdf", "data": pdf_data},
}

questions = {
    "findings": "What are the key findings in this document?",
    "charts": "Describe what each chart shows.",
}

client = anthropic.Anthropic()
message_batch = client.messages.batches.create(
    requests=[
        {
            "custom_id": custom_id,
            "params": {
                "model": "claude-opus-5-6",
                "max_tokens": 1024,
                "messages": [
                    {
                        "role": "user",
                        "content": [document_block, {"type": "text", "text": question}],
                    }
                ],
            },
        }
        for custom_id, question in questions.items()
    ]
)
```